**Is there a cap on how long a Claude Agent SDK subagent keeps going, and do I lose its work when it hits the cap?**

Set `maxTurns` in the `AgentDefinition`. It's an optional number giving the maximum agentic turns before the agent stops. The work isn't lost: at the limit, Claude Code returns the agent's output marked as partial, and you can resume the agent to continue. The partial marking requires Claude Code v2.1.246 or later, so check your version before depending on it. This TypeScript definition stops the agent after 10 turns:

```typescript
const agents = {
  "security-scanner": {
    description: "Scans code for security issues.",
    prompt: "You look for security vulnerabilities.",
    maxTurns: 10
  }
};
```